`except.tools` lists the tools whose results do not contribute URLs that `web_fetch` may fetch. It appears under both `web_fetch.url_sources.client_tool_results` and `web_fetch.url_sources.server_tool_results` in `anthropic_beta_bedrock_agent`, the Anthropic Terraform provider's resource for a Managed Agents agent on Amazon Bedrock. The list takes between 1 and 128 entries, each with a different name. An empty list is rejected; "all" is the way to leave out no tool's results.

```terraform
server_tool_results = {
  except = { tools = [{ name = "web_search" }] }
}
```